An operations analyst at an insurance brokerage built a workflow that summarizes incoming documents with Claude in Microsoft Foundry. The monthly bill is higher than her manager expected, and she wants a short list of things to check before asking for more budget.

Anthropic's page for the webinar "Claude in Microsoft Foundry: control the cost, prove the value," scheduled for November 12, 2026, names four ways to lower the cost of any Claude workload in Foundry: choosing the right model, setting effort, caching prompts, and trimming instructions. The page presents these as choices made on each Claude API call. Her review therefore has four questions: whether the model suits the job, what effort is set, whether prompts are cached, and whether the instructions can be cut down.